**Q: How many risks does Anthropic's initiating-coverage skill want in a company research report, and how long should each be?**

It asks for 8-12 distinct risks, each described in 50-100 words. Step 6 (Risk Assessment) of Task 1 (Company Research), in the initiating-coverage skill of the equity-research plugin in Anthropic's financial-services repository, sorts them into four categories with these listed ranges:

- company-specific: 4-6 risks
- industry/market: 3-4 risks
- financial: 2-3 risks
- macroeconomic: 2-3 risks

All four categories must be covered. The skill's quality standards repeat both the 8-12 count and the 50-100 word length.